Someone tidying a test script for a garden center's plant-care agent deleted a line that looked pointless, and now the opening events of some runs are absent. The deleted line was `sleep 1`.

That pause matters when following a Claude Managed Agents session with the Anthropic CLI. `ant beta:sessions:events stream` delivers only events emitted after the stream opens, and it prints nothing when it connects. With no signal to wait for, a script that starts the stream first can still send too soon and miss an event.

The line belongs between opening and sending:

```sh
exec {stream}< <(ant beta:sessions:events stream --session-id "$SID" --format jsonl)
sleep 1
ant beta:sessions:events send --session-id "$SID" \
  --event '{type: user.message, content: [{type: text, text: "Summarize X"}]}'
```

The full send-and-read loop built on this needs `ant` 2.14.1 or later and `jq`.